Most of Dmitri's day is spent in a terminal with a coding assistant. He would like that assistant to start sessions with the agents his team already runs, and he needs the command that connects the two.

With the MCP server quickstart for Claude Managed Agents (`managed-agents/mcp-server-typescript` in Anthropic's claude-quickstarts repository), Claude Code registration is one line:

```bash
claude mcp add managed-agents -- bun --env-file="$PWD/.env" run "$PWD/src/server.ts"
```

The command names the server `managed-agents` and has Bun run `src/server.ts`, the stdio transport, which Claude Code spawns as a subprocess. The `--env-file` flag points at the project's `.env`, where setup stored `CLAUDE_ENVIRONMENT_ID`. The paths are built from `$PWD`, so he runs it from the quickstart's directory. He can test it by asking: "list my managed agents, start a session with the first one, and relay this message to it: hello."